Claude Code users already have Anthropic's Claude API reference skill, because it ships with the product. Developers working in a different environment can add it as long as that environment supports Agent Skills. The place to get it is Anthropic's open-source skills repository, github.com/anthropics/skills, where it appears under the name `claude-api`. This `npx` command installs it:

```bash
npx skills add https://github.com/anthropics/skills --skill claude-api
```